Adaptive thinking on Claude Platform includes interleaved thinking, which is reasoning that occurs between tool calls. Because of that relationship, the model is the one that determines whether a given tool result needs more thought before the next step. On Claude Opus 5.6, for example, interleaved thinking makes reasoning after a result possible, but it does not guarantee a thinking block after every result.